Internal IT teams and managed service providers, usually shortened to MSPs, are the two audiences of a platform that combines remote monitoring and management (RMM) with unified endpoint management (UEM). That platform is LogMeIn Resolve, and the Claude marketplace on claude.com carries a connector that brings a Resolve environment into Claude.